**The `snap` function in the claude-for-msft-365-install `verify` skill**

`snap` is a shell function that the `verify` skill of Anthropic's claude-for-msft-365-install plugin uses to prove storage is retained. It lists the files in each Office app's `WebsiteData` (storage) and `wef` (manifest) trees with `find` and `stat`, sorted, against the real `$HOME`. Snapshots taken before and after the script are diffed, and only the removed manifest should appear. The skill also says to restore any planted files and re-diff.

```bash
snap() {
  for app in Excel Word Powerpoint; do
    find "$HOME/Library/Containers/com.microsoft.$app/Data/Library/WebKit/WebsiteData" \
         -type f -exec stat -f '%N %z %m' {} \; 2>/dev/null
    find "$HOME/Library/Containers/com.microsoft.$app/Data/Documents/wef" \
         -type f -exec stat -f 'WEF %N %z' {} \; 2>/dev/null
  done | sort
}
snap > before.txt;  <run the script>;  snap > after.txt;  diff before.txt after.txt
```